Sorting forum posts into on-topic and off-topic with a Claude-powered app produces two kinds of mistake: a post flagged wrongly and a post missed. Reporting a lone pass-rate would blur them together. The eval for such a task should instead give five separate figures, namely precision, recall, specificity and false-positive rate alongside overall accuracy. These come from the confusion matrix, the natural metric family for classification.